Claude is ad-free and will stay that way, Anthropic stated in its April 23, 2026 announcement of new connectors for everyday-life apps. Connectors link outside services to Claude, and Claude suggests them during conversations. In the same announcement Anthropic wrote: "There are no paid placements or sponsored answers in conversations with Claude."